Marisol runs IT for an architecture firm. A project lead asks her why Claude's guest setting in his Slack channel differs from what he expected, and she needs to know whether it was set on the channel or higher up.

The Anthropic Terraform provider, which is in public beta, answers this through the `anthropic_beta_claude_tag_slack_channels` data source. For each channel, `items.sources.guest_policy` reports the settings level that `guest_policy` comes from. Its six members are all read-only: `default`, `slack_channel`, `slack_default`, `slack_grid_channel`, `slack_parent_channel` and `slack_workspace`.

Marisol sets `include_inherited` to `true`, so that `settings` holds what applies once the levels above the channel are taken into account:

```hcl
data "anthropic_beta_claude_tag_slack_channels" "project" {
  slack_workspace_id = "T0123ABCD"
  slack_channel_id   = "C0456EFGH"
  include_inherited  = true
}

output "guest_policy_level" {
  value = data.anthropic_beta_claude_tag_slack_channels.project.items[0].sources.guest_policy
}
```